**Q: I came across something called Mitratech Legal in the Claude marketplace. What is it?**

Mitratech Legal is a plugin listed in the Claude marketplace that connects Claude to the Mitratech Legal Platform with ARIES™. It is built for people whose legal work is kept in Mitratech TeamConnect. From inside Claude, the plugin lets you find information, summarize matters and take action across that work. The listing sums it up this way: "Work with your Mitratech TeamConnect matters, invoices, approvals and records in Claude, powered by ARIES™." So the four kinds of TeamConnect material it names are matters, invoices, approvals and records.